A wedding planning app matches couples with vendors using written bios, photo portfolios, long contracts cut into pieces, and a final sort of the top results. The developer got the bios working, swapped in other model names for the remaining jobs, and left the function call unchanged.

Anthropic has no embedding model, so this Claude Platform project uses Voyage AI by MongoDB, where each model family has its own method:

- Bios: text embedding models such as `voyage-4` use `embed()`.
- Portfolios: the multimodal models `voyage-multimodal-3.5` and `voyage-multimodal-3` use `multimodal_embed()`.
- Contract pieces: the contextualized chunk models `voyage-context-4` and `voyage-context-3`, whose chunk vectors capture full document context, use `contextualized_embed()`.
- Final sort: rerankers such as `rerank-3`, which order documents by relevance to a query, use `rerank()`.

Only the bios keep the original Python call:

```python
import voyageai

vo = voyageai.Client()
result = vo.embed(["Florist specializing in wildflowers"], model="voyage-4", input_type="document")
```